# Comparing the three example replies in `review-issue`

The `review-issue` command, stored at `.claude/commands/review-issue.md` in Anthropic's claude-cookbooks GitHub repository, guides Claude through reviewing an issue and drafting a comment. It supplies three example response templates: a Bug Report Response, a Question Response and a Proposal Decline Response. They differ in what they say first, where they link and how they close. In the table, PR means pull request.

| Template | Core message | Links | Ending |
|---|---|---|---|
| Bug Report Response | It thanks the reporter, confirms that the link is broken and invites a PR that uses signed commits. | GitHub's documentation on signing commits | The maintainers will get it fixed if the reporter prefers not to submit a PR. |
| Question Response | It explains why the `cache_control` parameter is needed, with a placeholder for the explanation. | The prompt caching documentation and the Discord | Follow-up questions are pointed to the Discord. |
| Proposal Decline Response | It says the cookbooks focus on demonstrating Claude's native API capabilities directly. | None | The maintainers would reconsider a proposal reframed around the listed questions. |

The addresses used in the templates are these:

- Signed commits: https://docs.github.com/en/authentication/managing-commit-signature-verification/signing-commits
- Prompt caching: https://docs.claude.com/en/docs/build-with-claude/prompt-caching
- Discord: https://anthropic.com/discord

The broken link in the bug template and the `cache_control` question in the second template are sample cases that illustrate the form of a reply. Of the three, only the bug template commits the maintainers to a fix. The decline template's offer is conditional, since reconsideration depends on the contributor reframing the idea.